When Claude keeps misusing an MCP server's tools, the `build-mcp-server` skill's server-capabilities reference says where to put the fix: in a single line of server config whose text goes straight into Claude's system prompt. The line suits hints about tool use that have no room in any individual tool's description, for example the order in which two tools should be called. This setting is the server's `instructions` string, which the reference ranks as the spec's highest-leverage one-liner. The skill is part of the `mcp-server-dev` plugin.